**Q: After a tool call wraps up and the user sends a new message, what happens to the thinking block from that tool call? Must I keep it forever?**

It no longer has to stay in context once the tool use cycle is complete and you add a new `user` turn. What the Claude API does with it depends on the model:

- On models that strip previous thinking blocks, such as Claude Haiku 4.5, the API drops the block automatically when you pass it back.
- On models that keep previous thinking blocks, such as Claude Opus 4.5, Claude Sonnet 4.6 and Claude Haiku 5.5, the block remains in context unless you remove it with thinking block clearing, a context editing strategy for managing thinking from earlier turns.